**Q: What is Polar Analytics in the Claude marketplace?**

Polar Analytics is a plugin listed in the Claude marketplace for commerce brands. It brings a brand's data into one place and connects that data to Claude. The listing's tagline reads "Bring all your data in one place & connect it to Claude," and Polar describes itself there as "the trusted data layer for commerce brands." That phrase is Polar's own description of its product. The data layer is built from sources such as Shopify, Meta, Google and Klaviyo, and the listing presents it as the basis for asking Claude about measures such as ROAS, CAC and profit margins.